**To keep my support bot snappy I send the setting below to Claude Sonnet 5 on the Claude API. Tool calling has nothing to do with thinking, so my order-lookup tool should be unaffected, right?**

```text
thinking: {type: "disabled"}
```

The two are connected on Claude Sonnet 5. Once thinking is disabled, the model is less inclined to reach for a tool or to consider running a search. An application that depends on tool calls while thinking is off should add an explicit nudge to the system prompt. For your bot, that could read:

```text
Whenever a customer asks about an order, call the order-lookup tool before you answer.
```

For comparison, a Claude Sonnet 5 request with no `thinking` field at all runs with adaptive thinking, so thinking is off here only because you turned it off.